How does a script leave a Claude Tag Bundle with no instructions at all? Instructions are an optional part of a Bundle, the named set of access that Claude uses in Slack, and they are wiped by updating them to an empty string. Since all of the Bundle's attachments share one text, the change is not limited to a single channel. Claude Enterprise organizations do this with the beta Claude Tag API by passing `""` as `instructions`, here in Python:

```python
client = anthropic.Anthropic()

client.beta.organization.claude_tag.bundles.update(
    "capp_011CZkZjLP1cWxj5EtMmdgbq",
    instructions="",
)
```